Thirty minutes is the length that Claude Academy lists for lesson 3 of 4 in its course "AI Fluency for pK-12 Train the Trainer". A learner who has finished lesson 2, "How to use the kit", can plan on that half hour for the next step. The 30-minute third lesson is titled "Deck and facilitator guide".